**Sign in with your Console account**, an option under Claude Code's `/login`, doesn't renew every expired Anthropic credential profile. When a tool other than the keyless Console sign-in or `ant auth login` created the profile, this option leaves the profile untouched and creates an API key. Renew such a profile by signing in again with the tool that made it. For a credential an administrator provisioned, ask that administrator to issue a new one.